**The organization link behind user profiles on Microsoft Foundry**

The organization link is what a Microsoft Foundry deployment hosted on Anthropic depends on when it checks a user profile ID, the `uprof_` value identifying an end customer. Two organizations are involved: the one holding your Foundry resource and the one that created the user profile. When they aren't linked, the check can fail, and the request returns status `400` with error type `invalid_request_error`.